One team at a platform engineer's company swears by one code editor, a second team uses another, and nobody wants to switch just to get an AI assistant.

Money Forward had a similarly mixed set of IDEs, the editor environments developers work in. Anthropic's case study says Claude Code's CLI-based architecture, meaning it runs from the command line, proved essential for that diverse ecosystem. Engineers at the Japanese financial software company can use Claude Code with WebStorm, JetBrains IDEs, RubyMine and VS Code without changing their preferred tools.

The work they give it is broad. Money Forward engineers use Claude Code for full feature implementations, large-scale refactoring, pull request review automation and an automated onboarding system. The case study calls it the foundation for the company's engineering productivity across complex project development, automation tooling and developer experience.